**Do I have to restart a session to pull a secret out of it?**

A key stored in one of our vaults on Claude Managed Agents (beta) may have been exposed, and an agent is using it right now.

**Answer:** No restart is needed. Archiving or deleting the vault or the credential removes the secret from running sessions, though you should allow for a delay. That step alone leaves three gaps:

1. The sessions keep running, so send them `user.interrupt` as well.
2. Any token that the agent already fetched with the secret remains in the sandbox.
3. The key might be exposed, so rotate it at the service that issued it.